Six topics get their own reference file when you build interactive chat widgets for an MCP server with Anthropic's `mcp-server-dev` plugin: the iframe sandbox, HTML templates, widget messaging, payload size, abuse protection and directory submission. In that order the files are `iframe-sandbox.md`, `widget-templates.md`, `apps-sdk-messages.md`, `payload-budgeting.md`, `abuse-protection.md` and `directory-checklist.md`. All six sit in the `references/` folder of the `build-mcp-app` skill, which lives in anthropics/claude-plugins-official.